**I sent `10.0.0.5/24` to Claude's IP allowlist endpoint and got `10.0.0.0/24` back. Bug?**

Also, what formats can I put in there?

**Answer:** That's expected. The beta Replace IP Allowlist endpoint of the Claude API (`POST /v1/organizations/ip_allowlist`) returns every range in a normalized form, so `10.0.0.5/24` comes back as `10.0.0.0/24`. The `ip_ranges` body parameter is an array of strings listing every range the allowlist should hold. Each string is an IPv4 or IPv6 range in CIDR notation, or a single address:

```json
"ip_ranges": ["192.0.2.0/24", "2001:db8::/48"]
```

Watch for entries that describe the same network. If two elements of `ip_ranges` do, the request fails with HTTP 400 and the error code `ip_allowlist_duplicate_range`.